The review checklist in the board-minutes skill of Anthropic's corporate-legal plugin lists points for the reviewer to verify before draft minutes circulate. Four of them concern whether the record is accurate: each director's presence or absence matches actual attendance, the quorum is correct, the resolution wording matches what was actually approved, and votes are recorded correctly, including any abstentions or dissents. On the checklist they read:

```
□ All directors confirmed present/absent (check against actual attendance)
□ Quorum confirmed correct
□ Resolution language matches what was actually approved (check wording carefully)
□ Votes recorded correctly — any abstentions or dissents to note?
```